**Enterprise tier means everything is audited, right? So our Claude for Work chats generate Access Transparency records too?**

They don't. Access Transparency records views by Anthropic personnel of prompts and responses sent through the Claude Messages API or Claude Code sessions, within its eligibility limits. Claude for Enterprise and the Claude apps are excluded: Claude for Work, claude.ai Enterprise seats, Cowork and Claude in Chrome are all outside its coverage. The consumer plans, Claude Free, Pro, Max and Ultra, are excluded as well. An Activity Feed in the Compliance API with no `anthropic_access` entries therefore tells you nothing about content in those products, since they produce no such records.